The read wildcards `Get*` and `List*` in the managed IAM policies for Claude Platform on AWS extend to settings and records. A principal holding them can read each agent, environment, vault and webhook, every user profile in the account, registered encryption key ARNs and metadata, the organization's telemetry destinations, and its usage and cost data. The organization's Activity Feed is readable too if the Compliance API is on. Vault credential secrets, webhook signing secrets, encryption key material and telemetry destination header values are never exposed.